Someone who maintains a Model Context Protocol (MCP) server hears that the rules for extensions were rewritten. He blocks out a week, worried that he must rework the code in which his server and its clients agree on which extensions to use.

That work is not required by SEP-3392. This Process-type proposal, created on 2026-09-25, updates the extension lifecycle defined in SEP-2133, and it does not change how extensions are negotiated.

What SEP-3392 does alter is governance. It introduces the Experimental, Beta and Stable stages plus promotion to the core specification, and it sets which changes each stage allows and who approves them. He can leave his negotiation logic alone as far as SEP-3392 is concerned, and spend the time finding out which stage each extension he depends on has reached.